**Using a SOCKS5 proxy you already run**

Hana, a site reliability engineer, keeps a SOCKS5 proxy running on port 8081 of her workstation, with connection rules she has tuned over months. She wants commands that Claude Code runs in its sandbox to use it for SOCKS connections.

The matching Claude Code setting is `sandbox.network.socksProxyPort`. Its value is a number, a local TCP port, and it directs the sandbox to your own SOCKS5 proxy in place of the one Claude Code runs. Hana adds it to her user settings in `~/.claude/settings.json`:

```json
{
  "sandbox": {
    "network": {
      "socksProxyPort": 8081
    }
  }
}
```

From then on her proxy does the filtering. Claude Code stops applying its domain lists and network prompts to traffic sent there. By default the key is unset, and Claude Code starts its own proxy for SOCKS traffic. Where `allowManagedDomainsOnly` is set, only managed settings can set this port.